# First launch with Entra ID sign-in: Claude Desktop on 3P and Microsoft Foundry

An administrator who deploys Claude Desktop on 3P against Microsoft Foundry can give each user an individual identity through in-app Microsoft Entra ID sign-in. The app presents a **Sign in with Microsoft** page at first launch when two conditions hold: the tenant and client IDs (`inferenceFoundryTenantId`, `inferenceFoundryClientId`) are set, and `inferenceCredentialKind` is `interactive`. The button on that page begins a sign-in against `login.microsoftonline.com`. From there the experience branches on `inferenceFoundryAuthFlow`.

With the key unset or equal to `device-code`, the app shows a short verification code and launches the default browser at the Microsoft sign-in page. The user types the code there and approves access.

A value of `browser` also sends the user to the Microsoft sign-in page in the default browser, but no code is involved. After the user signs in and approves access, the browser displays a confirmation page, and the user returns to the app.

The value `broker` keeps the browser out of the process. The operating system's native Microsoft account picker appears, and the user chooses a work account or signs in to one. The dialog then closes, and the app dismisses its own sign-in page.

Sign-in adds a network destination. Devices must reach `login.microsoftonline.com` as well as the Microsoft Foundry endpoint, which the app constructs as `<resource-name>.services.ai.azure.com`. The in-app configuration window lists both hosts in its **Egress** section automatically once `inferenceFoundryResource` and `inferenceFoundryTenantId` have values. If the organization routes requests through a gateway, that section shows the gateway's host in place of the resource host.